When a React app built on the Zoom Video SDK has to show details about the local user of the current session, one hook call supplies that object. In the Zoom plugin's example, the name is taken from `userName` and the video state from `bVideoOn`. The hook that provides it is `useMyself()`, part of the package `@zoom/videosdk-react`.

```tsx
const myself = useMyself();

<div>{myself.userName} - {myself.bVideoOn ? 'Video On' : 'Video Off'}</div>
```